A vice president at a buyout fund has just been handed a new acquisition target and needs one organized way to decide what to investigate, what to ask the seller for and how to raise problems as they surface. The `dd-checklist` skill addresses this. It belongs to the private-equity vertical plugin in Anthropic's GitHub repository anthropics/financial-services, where vertical plugins bundle skills, slash commands and data connectors by financial-services sector.

The skill generates and tracks due diligence checklists, that is, lists of what a buyer examines before a deal. Each checklist is tailored to three things: the target company's sector, the deal type and the deal's complexity. It covers all major workstreams and comes with request lists, status tracking and red flag escalation. The repository's README notes that its agents draft work product for review by a qualified professional and do not make investment recommendations.